**Filling in `user_profile_id` for an approval**

The pushed authorization request, which passes a Linked billing approval's details to `auth.claude.com`, has to name the customer. It does so in `user_profile_id`, with a value shaped like `uprof_01HV9Z`, not with your own customer ID. Linked billing is a Claude Platform OAuth beta feature. For a customer who has no profile yet, the value is the `id` of the object returned by this Anthropic Python SDK call:

```python
profile = client.user_profiles.create(
    name="Example Customer Inc.",
    external_user_details={"reference_id": "cust_2abc3def"},
)
```